**We only have a couple of Claude Code plugins. Creating a whole repository just to act as a marketplace feels like overkill. Is there a lighter way?**

There is: declare the marketplace inline. In Claude Code's `extraKnownMarketplaces` setting, which registers plugin marketplaces by name, use the `settings` source type. The marketplace then lives in the settings file, with `name` and `plugins` fields, and needs no hosted repository.

Three rules apply. The source's `name` must match the marketplace key, so an entry keyed `team-tools` has `"name": "team-tools"`. The plugins it lists must reference external sources such as GitHub or npm. Finally, listing a plugin doesn't turn it on; you still enable each one separately in `enabledPlugins`, which uses keys in the form `plugin-name@marketplace-name`.